**Reading a trace: what the `messages` array holds during a batched Claude Fable 5.1 loop**

Suppose a Python agent on Claude Fable 5.1 has a `read_file` tool and needs two rounds of reads. Its history grows in this order:

1. `user`: the task.
2. `assistant`: `response.content` exactly as returned, with any thinking blocks and two `tool_use` blocks.
3. `user`: two `tool_result` blocks and nothing else.
4. `system`: a batching reminder with `clear_at: "next_user_message"`.
5. `assistant`: another `tool_use` block, again stored untouched.
6. `user`: one `tool_result` block.
7. `system`: a new copy of the reminder.
8. `assistant`: the final answer. Its `stop_reason` isn't `"tool_use"`, so the loop breaks.

Entry 3 shows how batched calls are answered. Every `tool_use` block gets a matching result, tied to it by `tool_use_id`, and all results share one user message. If the second file is missing, the client still answers that call, with error text and a flag:

```python
{
    "type": "tool_result",
    "tool_use_id": block.id,
    "content": f"File not found: {path}",
    "is_error": True,
}
```

Entries 4 and 7 are turn-scoped system messages, a beta feature enabled by the header `mid-conversation-system-clear-at-2026-08-21`. Both contain the same sentence: "First privately list what you need next; then request every item that doesn't depend on another's result in this one response."

The arrival of entry 6 changes what the model sees. Entry 4 now has a later user message behind it, so the Claude API clears it. It stays in the array, hidden from the model and costing no input tokens, while entry 7 is the only copy the model reads.